**Q: I need to see how many sessions and how much energy each of my team's chargers handled last month. Can the Monta plugin for Claude produce that?**

Use the `/charger-report` command. It pulls the Monta charger report for a team and a period and then summarises it. The report shows sessions and kWh (kilowatt-hours of energy) per charge point, so the figures are broken down charger by charger. In your case the team is yours and the period is last month. `/charger-report` is one of six commands in the Monta plugin, which connects Claude to Monta's hosted MCP server to operate EV charging infrastructure through the Monta API.